Repository visibility is one of the context entries in `autoMode.environment`, the setting that describes your environment to Claude Code's auto mode classifier. Its default is to assume that a repository is private. That assumption holds unless the classifier has evidence that the repository is public, such as its remote host and name. You can state the visibility yourself by naming the repository as public in this entry, and saying so in your message works too.